A startup's chief technology officer faces a long bug list and is tempted to hand all of it to AI agents on their first day, with nobody reviewing the results.

Lesson 4 of Anthropic's article "Building effective human-agent teams" points to a slower path: build trust over time. Teams at Anthropic grant agents autonomy in proportion to demonstrated reliability, then expand it deliberately. The article reports that engineers have successfully dispatched agents on their team to handle 500 bug fixes independently, and it adds that things certainly did not start off that way. It compares agents to a new human colleague, whose capabilities take time to assess and who usually needs multiple feedback cycles before the tacit knowledge about doing tasks well is made explicit. For the CTO, this means reviewing agent work manually in the beginning and widening its scope after repeated successes.